Moving a Claude Pro plan from monthly to annual billing does not remove the ability to cancel. A subscriber who has made the switch, and whose next billing date is now a year from the switch date, may still end the subscription at any time. Cancellation is done from the billing settings, the same area of Claude where the change to annual billing begins.